**Run now and the on/off switch**

**Run now**, on the detail page of a Claude Code cloud scheduled task, starts a run immediately instead of waiting for the next scheduled time. The on/off switch at the top of that page pauses or resumes the schedule. While paused, a task keeps its configuration and doesn't run until you turn it back on. Cloud scheduled tasks, formerly routines, are in research preview on Pro, Max, Ultra, Team, and Enterprise plans.